**I'd love to keep just one connection open. Since the session stream already summarizes what subagents do, surely it can relay their live text as well?**

It cannot. In Claude Managed Agents multiagent sessions (beta), live previews (text delivered as the model generates it, opted into with `event_deltas[]`) are scoped to a thread. The session-level stream previews only the primary thread, where the coordinator runs. A child thread's previews go out on that child's stream alone and are never cross-posted, whatever parameters you pass to the session stream.

The condensed subagent view on the session stream consists of thread status transitions and cross-thread messages. To watch a subagent write, open its own stream at `GET /v1/sessions/{sid}/threads/{tid}/stream` with the `event_deltas[]` opt-in.